**Fields of a batch in List Message Batches**

In the example response of the Claude API's List Message Batches endpoint (`GET /v1/messages/batches`, beta reference), a batch in `data` carries an `id`, a `type` of `"message_batch"`, a `processing_status`, `request_counts`, a `results_url` and five timestamps: `created_at`, `ended_at`, `expires_at`, `archived_at` and `cancel_initiated_at`. This excerpt omits `request_counts` and `results_url`:

```json
{
  "id": "msgbatch_013Zva2CMHLNnXjNJJKqJ2EF",
  "archived_at": "2024-08-20T18:37:24.100435Z",
  "cancel_initiated_at": "2024-08-20T18:37:24.100435Z",
  "created_at": "2024-08-20T18:37:24.100435Z",
  "ended_at": "2024-08-20T18:37:24.100435Z",
  "expires_at": "2024-08-20T18:37:24.100435Z",
  "processing_status": "in_progress",
  "type": "message_batch"
}
```